# How to control subagent nesting in Claude Code

Claude Code subagents, the workers Claude delegates tasks to, can use the `Agent` tool to start subagents of their own. You can limit this for the whole setup or for a single subagent.

## Set a depth for every subagent

Give the `CLAUDE_CODE_MAX_SUBAGENT_SPAWN_DEPTH` environment variable the number of subagent layers you want beneath your main conversation. The default is three. This `settings.json` entry allows two:

```json
{
  "env": {
    "CLAUDE_CODE_MAX_SUBAGENT_SPAWN_DEPTH": "2"
  }
}
```

Your subagents can now hand work to a second layer, and that second layer cannot delegate again through `Agent`. A value of `1` keeps subagents from delegating with the tool at all.

Know what the lowest layer does. Claude Code removes `Agent` from subagents at the limit, so each one finishes its assignment alone and returns one summary. A fork, which inherits its tool list instead of starting fresh, is the exception: it still lists `Agent`, but a call returns an error rather than spawning.

## Block one subagent

Some subagents, such as a read-only reviewer, should never start others with the Agent tool. Edit that subagent's definition in one of two ways:

1. Leave `Agent` out of its `tools` list.
2. Put `Agent` in its `disallowedTools`.

## Define the subagents that get nested

No separate location exists for nested subagents. Put their definitions in the same scopes you use for top-level ones, such as user or project scope. By default, a nested subagent that you define uses the model of the subagent that spawned it.